**Ordinary error handling is still needed**

A request can be refused by one model, picked up by a second, and then fail with a server error while the second model is working. The caller receives that error, exactly as on a direct Claude API request, so the application's usual handling for server errors has to cover this path too. The timing matters: the rule concerns errors that happen after the attempt has started. This is how server-side fallback (beta) treats them.